`anthropic.com/role=sandbox` is the label selector that picks out self-hosted Claude Managed Agents sandbox pods in the `cma` namespace on Kubernetes. Once a session has started a sandbox, use it to list each pod with its runtime class and node:

```bash
kubectl -n cma get pods -l anthropic.com/role=sandbox \
  -o custom-columns=NAME:.metadata.name,RUNTIME:.spec.runtimeClassName,NODE:.spec.nodeName
```

If `runc`, the standard container runtime, is set up correctly, the session's pod has `runc` in the `RUNTIME` column and one of your sandbox nodes in the `NODE` column.